**Clear language context**

Clear language context means telling Claude explicitly which input and output languages are wanted. Claude can detect the target language automatically, yet stating the languages improves reliability. Fluency can be improved with one more instruction, which asks Claude to use "idiomatic speech as if it were a native speaker." A prompt might therefore say that the input is English, that the output should be French, and that the French should be idiomatic in this way.